**Missing text after continuing a truncated Claude response**

Code that stitches together partial outputs from the Claude Messages API depends on finding the partial text in `content`. It reads that text after a `max_tokens` stop, sends it back as an assistant message, and prompts Claude to go on. Some requests return `content` without the unfinished block, and the stitched result can then have gaps. This happens when the request has turned on Resumable Messages, currently in beta, and such requests should use the Resumable Messages procedure to resume the turn.